**Q: Our on-call rules send each failed Managed Agents workflow run to either the "agent logic" team or the "integrations" team. Where should `program_error` go?**

**A:** The value can't settle that. In Claude Managed Agents (beta), a dynamic workflow run ends with `result.error.type` set to `program_error` in three situations: the workflow's code failed, the workflow let a failure on one of its threads (or in creating one) end the run, or it broke a workflow rule that is not a limit.

The second situation includes dependency trouble. If the model, an MCP server or credentials make a thread fail and the workflow lets that end the run, you also get `program_error`. Before routing, check the streams of the run's threads for `session.error`, which is how dependency failures are reported.